Vision, meaning image input, runs through the regular `client.messages.create` call in the Claude API TypeScript SDK. The user message's `content` is written as an array of blocks instead of a string. In both the URL pattern and the base64 pattern, the image block is the first element, and the text block with the question or instruction follows it.

```typescript
content: [
  { type: "image", source: { type: "url", url: "https://example.com/image.png" } },
  { type: "text", text: "Describe this image" },
]
```